An accounting firm has agents that prepare reports on a timetable. Several staff can change those timetables, and the operations lead maintains a spreadsheet by hand to remember which ones are active.

Claude Managed Agents (beta) calls these scheduled deployments, and webhooks report their lifecycle:

- `deployment.created`: a scheduled deployment was created.
- `deployment.updated`: its properties changed, for example the schedule.
- `deployment.paused`: it was paused.
- `deployment.unpaused`: it was unpaused and its schedule resumes.
- `deployment.archived`: it was archived.
- `deployment.deleted`: it was permanently deleted.

An endpoint subscribed to all six can keep the overview current automatically. Events carry only `type` and `id`, so the handler fetches the deployment with a `GET` call to read its current properties. For `deployment.deleted` nothing is left to fetch, and the row can be removed directly.